**Replacing a regular expression that fishes for JSON**

Wen's team catalogues second-hand books. They ask Claude for JSON in the prompt and then cut it out of the reply with a regular expression. One service describes its data with Zod, another with Valibot, and a third keeps plain JSON Schema objects.

The Anthropic TypeScript SDK provides structured output helpers that parse JSON outputs from Claude for all three: JSON Schema, Zod, or any library implementing Standard Schema. Each helper builds the value for `output_config.format`, and the result is read from `parsed_output`.

- Zod uses `zodOutputFormat` from `@anthropic-ai/sdk/helpers/zod` with `client.messages.parse()`.
- JSON Schema uses `jsonSchemaOutputFormat` from `@anthropic-ai/sdk/helpers/json-schema` with `client.messages.parse()`.
- Standard Schema libraries such as Valibot and ArkType use `betaStandardSchemaOutputFormat` from `@anthropic-ai/sdk/helpers/beta/standard-schema` with `client.beta.messages.parse()`; this support is currently under the beta namespace.